**Parallel sessions, shell commands, and shared state**

*I plan to run many sessions at once, all writing files with the same names. Will they collide? Also, what constrains the shell?*

In a cloud environment for Claude Managed Agents (beta), they won't collide on the filesystem. Each session gets its own isolated Linux container, and sessions do not share filesystem state. The exception is memory stores: sessions that attach the same memory store share that store, so account for that if you attach one store to several sessions.

`bash` and the file tools run in the sandbox. Three things limit them: the environment's networking, the tool set, and permission policies.